Helen, a bookkeeper who also manages her own investments, likes to know exactly what a piece of software can do before she links it to an account. She wants the complete list of operations Claude would have if she connected her brokerage.

The Interactive Brokers (IBKR) integration for Claude provides ten tools, the named operations available once an IBKR account is connected:

```
get_account_balances
get_account_positions
get_account_summary
get_order_instructions
get_orders
get_portfolio_allocation
get_price_history
get_price_snapshot
get_trades
search_contracts
```

Nine of the names begin with `get_`, and the tenth is `search_contracts`. Three refer to the account, one to portfolio allocation, two to prices, and three to orders, order instructions and trades. Helen works with the integration through natural language, asking Claude about balances, positions, allocations or open orders, or requesting real-time quotes and historical market data.